**Q: My workshop agent's README has a heading for the system prompt. I assumed I should paste the whole prompt under it. Right?**

Not according to the agent README template in anthropics/agent-sdk-workshop. "The system prompt" sits under "What to tinker with", and it lists specific things a reader can tune in the agent's system prompt, the instructions the agent is given. Each item is paired with a question about the result:

```markdown
### The system prompt

- [Specific thing to tune] — what changes?
- [Another specific thing] — does being explicit help?
```

Fill each bracket with a concrete aspect of your agent's prompt, then attach a question such as what changes when it is adjusted, or whether being explicit about it helps.